**Conversation: grouping remote sessions by cost code**

Two engineers discuss a report that groups Claude Enterprise remote sessions (such as Cowork sessions in the cloud) by tag, using the Compliance API.

**Priya:** Where do the cost codes come from?

**Tomás:** Users add them as tags. A user can tag a session that they own, provided it isn't in a project and the organization is one of the eligible Claude Enterprise organizations. Both `GET /v1/compliance/apps/sessions/remote` and `GET /v1/compliance/apps/sessions/remote/{session_id}/messages` return a `tags` object in the same format that chats use:

```json
"tags": {
  "cost_code": "CC-4410"
}
```

**Priya:** So I label every `{}` as "user never tagged it."

**Tomás:** That label would sometimes be wrong. An untagged session shows `{}`, but so can one in a project, one stored under a customer-managed encryption key, or one whose organization isn't eligible. Those are examples, not a closed list.

**Priya:** What happens if the tags can't be read for one session?

**Tomás:** The entire request fails with a 503. Retry it with backoff.

**Priya:** When someone corrects a code, my `updated_at` poll picks it up?

**Tomás:** It can miss it. Watch the Activity Feed for `ccr_session_tags_updated`. It gives you the IDs of the changed tag keys, without key text or values. Moving a session into or out of a project records nothing under that activity. And if a chat continues in the session, the tag change is logged as `claude_chat_tags_updated` instead.